**`secret_store` authentication to cloud secret managers**

`secret_store` is the settings section that lets a self-hosted Claude Managed Agents server write vault credential secrets to a secret manager. For the three cloud services, the server authenticates in ways that it also uses elsewhere. To AWS Secrets Manager and to Google Cloud Secret Manager, it authenticates as it does for inference. To Azure Key Vault, it authenticates with Microsoft Entra ID, as it does for Microsoft Foundry.